Claude's first forecast memo for Nkechi, finance lead at a nonprofit theater, was sensible but did not read like the ones her board knows. She also had only half an hour to review it and no idea which parts deserved the closest look.

Two small changes improve the draft. First, she drops a memo she likes into the working folder, the folder on her machine that she gave Claude access to in the Claude desktop app. Claude then matches the example's structure and voice. Second, she adds one line to her forecasting prompt:

```
flag anything you're not confident about
```

Claude marks the points it is unsure of, so Nkechi knows where to look first when she reviews. The example shapes how the draft reads, and the added line tells her where to spend her review time.